**A managed MCP server shown as held in `/mcp`**

When `/mcp` in a Claude Code session reports a managed MCP server as held by a mod, a plugin the user installed has kept that server from connecting. This is possible from v2.1.323 onward. To make sure users' mods can't hold an organization's servers, refuse those mods altogether by setting `allowManagedModsOnly` on the built-in guard in managed settings.